**Choosing between rules alone and rules with samples**

Two colleagues at a publishing house each want Claude to follow their conventions. The copy editor has a short list of punctuation rules. The communications lead has rules plus a stack of past newsletters that show the tone she wants.

Each can write a custom skill, a folder with a `SKILL.md` file of instructions, and Anthropic's skills repository (github.com/anthropics/skills) has a model for both:

- **`brand-guidelines`** is a single `SKILL.md` with no scripts or reference files. It is a good model for an instructions-only skill such as a style or formatting rule, which suits the copy editor.
- **`internal-comms`** is instructions plus an `examples/` folder of sample documents that `SKILL.md` tells Claude to consult, which suits the newsletters.

Both should keep the example's folder layout and frontmatter and replace the instructions with their own.